Cost per lead, click-through rate (CTR), cost per acquisition (CPA), advertising cost of sales (ACoS) and return on ad spend (ROAS) are measures of how ad campaigns perform. A plugin in the Claude marketplace states in its listing that it tracks all five from Claude. It is the Adspirer Advertising Agent, which also launches and optimizes campaigns by way of an MCP server hosted by Adspirer.